The marketing-monday skill in Anthropic's Small Business plugin outputs its weekly growth brief as one page in chat, and the three recommended actions come last on that page. After delivering it, Claude is told to offer a single time to save the brief as a file or to post it to Slack, and then to stop asking.